Moving only `resumption` below the conversation can leave a request body in the wrong order. Consider a turn on Claude Models on Google Cloud (Google managed) that uses prompt caching and Resumable Messages (beta), and that raises its token limit or adjusts its server timeout between requests. Those fields change during the turn, so they too must follow `messages` in each body:

```json
{
  "messages": [...],
  "server_timeout_minutes": 30,
  "max_tokens": 4096
}
```

The rule reaches every top-level field that changes, `max_tokens` and `server_timeout_minutes` included. Python, Go, Java, and PHP SDK users skip the ordering and never vary `max_tokens` within the turn.